ChatAndBuild's Founder and CEO, Christel Buchanan, said in Anthropic's case study that "Claude transformed us from a development platform into an entrepreneurship enablement engine." She claimed the company had made entrepreneurship accessible to anyone with domain expertise. Her examples were a therapist creating and monetizing therapeutic AI agents, a fitness trainer building personalized workout applications and a financial analyst creating DeFi strategy agents.